Noor wants a low-risk cleanup of her Claude Code folder: only things she won't miss. She asks which items under `~/.claude/` come back on their own or have no visible effect.

Two cached files cost nothing to delete because Claude Code refreshes them. `~/.claude/cache/changelog.md`, the changelog copy shown by `/release-notes`, is refreshed in the background. `~/.claude/policy-limits.json`, the cached feature policy settings present for some account types, is refreshed automatically.

`~/.claude/remote-settings.json` is the cached copy of her organization's server-managed settings. Deleting it removes that copy, which is re-fetched the next time Claude Code starts.

Three directories can also go with nothing user-facing lost: `~/.claude/debug/`, `~/.claude/plans/`, and `~/.claude/shell-snapshots/`.